**Does every Linked billing app go through Anthropic's review?**

*A colleague told me review is mandatory for everyone who publishes a Linked billing app on Claude Platform. Our company receives invoices from Anthropic for API usage. Do we have to wait for review too?*

Your colleague described the usual path, but your organization is the exception. Normally, opening a Linked billing app to customers means proving your domain and publishing the app, after which Anthropic reviews it. When an organization has invoiced billing, meaning Anthropic invoices it for its API usage, its app skips that review. Since that describes your company, the review step doesn't apply to your app. Linked billing is part of Claude Platform OAuth, which is in beta, so this behavior can change.